On a train, Leila opens Claude on her phone to continue some logistics work. A live artifact she built in July 2026 won't work there, and neither will a plugin that her team relies on. Both were fine on her laptop that morning.

She has met a current limitation of Claude Cowork: some features are desktop-only. Live artifacts created before August 19, 2026 work through the Claude Desktop app only. The same holds for plugins that include local MCP servers. A plugin is a package that bundles skills, connectors, and sub-agents, and hers includes such a local server.

Cowork itself is offered on web and Claude Mobile as well as desktop, but for these two things Leila needs to open Claude Desktop. The app is available for macOS, Windows, and Linux (beta) at claude.com/download.